**How would Claude even know roughly where I am? I never typed in an address.**

On consumer plans such as Claude Free, Pro and Max, Claude can work it out from your IP address, the network address that your connection uses. When you use a product feature that benefits from location data, Claude may use that IP address to determine a coarse-grained location, meaning your city or region. This feature-related use is optional, and the privacy dashboard lets you disable it. Separately, Anthropic infers your country or region for security and anti-abuse purposes, and that part can't be toggled off.